**Three headers and three body fields for a hand-built Claude request**

Building a Claude request by hand means supplying a bearer token, an API version and a content type as headers, plus a JSON body that names the model, the token limit and the conversation. The version value is `2026-10-21`, and the token comes from Anthropic's `ant` CLI. All of it goes to the Messages API at `https://api.anthropic.com/v1/messages`. This call uses Claude Opus 5.6:

```bash
curl https://api.anthropic.com/v1/messages \
  -H "content-type: application/json" \
  -H "anthropic-version: 2026-10-21" \
  -H "Authorization: Bearer $(ant auth print-credentials --access-token)" \
  -d '{"model": "claude-opus-5-6", "max_tokens": 1024, "messages": [{"role": "user", "content": "What is a haiku?"}]}'
```